**Example DOCX skill: converting Word documents to images**

The example DOCX skill in Anthropic's November 19, 2025 article "How to create Skills: Key steps, limitations, and examples" is a set of custom instructions for Claude, written in a SKILL.md file. For visual analysis of a Word document, it prescribes two steps. The document is first converted from DOCX to PDF, and the PDF's pages are then converted to JPEG images.

```bash
soffice --headless --convert-to pdf document.docx
pdftoppm -jpeg -r 150 document.pdf page
```

The second command creates files such as `page-1.jpg` and `page-2.jpg`.